**Why does Claude Desktop still ask me before running shell commands when they're sandboxed?**

*I'm new to Code sessions in Claude Desktop. Our admin says shell commands run in a sandbox, so why do I keep getting approval prompts?*

That is expected if your session is in **Manual** or **Accept edits** mode. In those two modes, many sandboxed shell commands ask you first, because they go through Claude Code's regular permission flow.

The sandbox does a separate job. In Code sessions, Claude Desktop uses it to limit what a shell command can reach: the `allowedEgressHosts` setting produces a network sandbox, and `allowedWorkspaceFolders` produces a filesystem sandbox. The prompts come from the permission flow. Claude Code's `sandbox.autoAllowBashIfSandboxed` setting changes this: when it's `true`, most sandboxed commands run without asking.